One submission per 24 hours is the allowance, and it is counted for the whole Claude Platform on AWS organization rather than for each user. If a colleague asked for a rate limit increase through the Claude Console form this morning, the form takes no second request this afternoon. A submission has all fields completed, with approximate numbers permitted, and goes out through **Send request**. Anthropic support then reviews it and answers at the single address typed into **Contact email** on the **Request higher limits** form.